The evaluation script for a hotel-housekeeping app's repair bot prints one column: pass rate. When the developer swaps Claude Opus 4.7 for Claude Opus 4.8, that column barely moves, and the ticket is about to be closed as "no gain." The script lacks a second column, cost per solved task, meaning total spend divided by the tasks actually fixed. Anthropic saw this pattern on its 478-problem SWE-bench Pro coding subset, with one run per model at shipped defaults and costs priced as a customer is billed. Claude Opus 4.8 solved the same share of tasks as Claude Opus 4.7, and each solved task cost 14% less. Because that result rests on single runs of one benchmark, the developer should add the cost column and repeat the comparison on the app's own bugs before switching.